**The descope-fga-schema skill**

`descope-fga-schema` is a skill in the Claude marketplace's Descope plugin that authors, edits or applies a Descope FGA (fine-grained authorization) schema using the ReBAC/ABAC DSL. ReBAC is relationship-based access control, ABAC is attribute-based access control, and DSL means domain-specific language. The skill is meant for requests to create a new FGA schema, modify an existing one, or add types, relations, permissions or conditions.